**Going through Google's gateway worries me a bit. Will my streaming parser, beta headers and JSON bodies need a Google-specific format on Claude Models on Google Cloud (Anthropic managed)?**

They carry over unchanged. Claude Models on Google Cloud (Anthropic managed) differs from the Claude API in its base URL (project-scoped, on `claude.googleapis.com`), its authentication (a Google access token in `Authorization: Bearer`), and its workspace handling (the ID sits in the URL). Everything else matches the Claude API, including the `anthropic-version` and `anthropic-beta` headers, the request body, streaming, and the response.

Watch one exception: request size. Messages and Token Counting requests have a lower size limit on this offering than on the Claude API. If you send large payloads to either endpoint, look up the number under request size limits in the Claude API overview before you switch.